**What lands in a standard collector**

An infrastructure lead plans to store Office add-in telemetry next to server timing data, with the same permissions, expecting only durations and status codes.

A custom OpenTelemetry collector for Claude for M365 (Claude Enterprise or direct-provider deployments) holds much more. In the standard setups, meaning those not delivered by an administrator-managed settings document, all span attributes are included, and they carry user-generated content: prompt text, tool inputs and outputs, and document URLs. The allowlist filter that strips sensitive attributes on the Anthropic path does not run on this path. Assistant response text, however, is not included in these setups, so Claude's replies will not be there.

Her organization owns the collected data. When she scopes access controls and retention, she should treat the endpoint as containing prompt, document, mailbox, and calendar content.